CMEK, short for customer-managed encryption keys, affects more than encryption on Claude Enterprise. Adding a key, for example from Google Cloud KMS, turns off or changes some features for every user in the organization. The key also can't be removed or replaced afterward, so a trial in your main organization can't be rolled back. To try CMEK first, add the key in a separate organization, and learn which features turn off or change before you start.